To override a saved `tui` setting at startup, Claude Code users can turn to environment variables, which sit at the top of an ordered list where the first match decides the renderer. Forcing classic takes `CLAUDE_CODE_NO_FLICKER=0` or `CLAUDE_CODE_DISABLE_ALTERNATE_SCREEN=1`. Forcing fullscreen rendering (a research preview) takes `CLAUDE_CODE_NO_FLICKER=1`, which is checked second, so it loses if `CLAUDE_CODE_DISABLE_ALTERNATE_SCREEN=1` is also set. Two cases are settled before the list: attached background sessions are always fullscreen, and other screen reader mode sessions are classic.